Dispatchers using a taxi fleet's routing copilot want answers sooner. The copilot calls Claude Opus 5.5 through an ordinary Microsoft Foundry deployment, and the developer has been searching for a beta flag that would speed it up. No flag is involved. Fast mode, the higher-speed option, needs no beta flag on Claude Opus 5.5, and it is priced at $8 / $40.

On Foundry it comes as its own deployment, `claude-opus-5-5-fast`, and is available hosted on Azure only. The developer should create that separate deployment and direct the copilot's traffic to it; a Hosted on Anthropic deployment doesn't provide it.

The first-party Claude API also offers fast mode on Claude Opus 5.5. Amazon Bedrock and Claude Platform on AWS have no fast mode, and Vertex AI doesn't offer it for this model.